"What is the capital of France?" reaches the model `claude-opus-5-6` from Python once it is wrapped as a user message, a dictionary of the form `{"role": "user", "content": ...}`, and placed in a list. The Anthropic Python SDK sends that list to the Claude API together with the model name and a `max_tokens` value, here 16000. With `client` created as `anthropic.Anthropic()`, the method that carries all three is `client.messages.create`:

```python
client.messages.create(model="claude-opus-5-6", max_tokens=16000, messages=[{"role": "user", "content": "What is the capital of France?"}])
```